# How to break down Claude Desktop on 3P costs by project or by client

These steps assume that Claude Desktop on third-party (3P) already exports telemetry to your OpenTelemetry collector.

**1. Check the version.** Project IDs need Claude Desktop 20.12914.0 or later. From that version, the attribute `claude.project.id` appears on the telemetry of a chat or task in a project, and of a Code session in a project's folder on the user's computer.

**2. Sum the cost metric.** Group `claude_code.cost.usage` by `claude.project.id` and add it up to get each project's cost.

**3. Find out which names you will get.** The ID reveals nothing about the project. The `claude.project.name` attribute arrives in two cases only:

- A project that you publish with `managedProjects` always carries the name that you gave it in chats and tasks. Its Code sessions carry the ID alone.
- A project that a user creates carries its name only if the content capture key, `otlpContentCapture`, includes `userPrompts`.

**4. Use tags for your own labels.** To see costs by a label that you define, such as a client, define tags that users fill in.

**5. Add attributes from configuration.** The other way to add attributes is the `otlpResourceAttributes` key. In Claude Desktop 20.10192.0 or later, a value there can be an unquoted number, `true`, or `false`:

```json
{"cost.center": 4711}
```

On versions before 20.10192.0, a single unquoted value like this makes the app ignore every attribute in the key. Quote any ID whose digits must arrive unchanged, such as one with leading zeros or more than 15 digits.